**How to adapt the Claude Code Migration Kit to another ecosystem**

The Claude Code Migration Kit (anthropics/code-migration-kit-with-claude-code) ships dependency mappers for three targets: Python, JS/TS and C headers. A dependency map supplies the order from which the translation manifest is generated. For a different ecosystem, the route is a fork.

1. **Fork rather than submit.** The kit is reference code published as a companion to a blog post, and it is not accepting contributions. It is not actively maintained, and issues and PRs are not monitored. The license is Apache-2.0, and users are welcome to fork it and adapt the dependency mappers for their own ecosystem.

2. **Read the scripts.** Besides the mappers, `scripts/` contains a queue runner, a manifest builder and a build daemon.

3. **Consult the fixtures.** `fixtures/` holds test trees and expected outputs for every script, showing what each existing script should produce.

4. **Review the templates.** `templates/` provides RULEBOOK.md, inventory.tsv and settings.json, together with an explanation of why each rule exists. Those reasons are the material to read before altering a rule.

5. **Compare with a finished run.** `examples/` contains a complete example run. Its rulebook is filled in, and it includes an inventory, a diff report and parity scripts, so the templates can be read beside completed counterparts.

6. **Check the test history.** `RUN-NOTES.md` records receipts from the kit's own test runs.

The kit defaults to structure-preserving migrations (same architecture, same data structures, new language). If the project also redesigns as it migrates, parts of the kit change and one part, the bakeoff between two translators, becomes invalid.